# Infrastructure change request: keepalive pings on the LiteLLM proxy

**Requested by:** the team that runs the Claude-based report generator

**Problem.** Streaming calls to Claude that pass through our LiteLLM proxy on `/chat/completions` time out when Claude thinks for a long time. The generator never displays thinking summaries, yet it is affected.

**Cause.** While Claude thinks, the Claude API holds the stream open by sending events that contain no text, for example `thinking_delta` events whose `thinking` string is empty. LiteLLM's OpenAI-format routes, `/chat/completions` among them, drop those empty events. The client downstream of the proxy hears nothing during long thinking and gives up.

**Options.** Any single one of these avoids the timeout:

1. Raise the timeout in the client.
2. Call LiteLLM's `/v1/messages` route.
3. Configure a keepalive on the LiteLLM proxy.

**Requested change.** Option 3, since several internal clients share this proxy and one edit covers its OpenAI-format traffic. In the proxy's configuration file, under `litellm_settings`, set `sse_keepalive_ping_interval_seconds` to `15`.

**Related finding, separate ticket.** One internal service calls the Claude API directly, without LiteLLM, and also times out. It receives the empty events, but its idle timer restarts only when text arrives, so a long reasoning phase looks like silence to it. The proxy setting has no bearing on that service. Its fix is to restart the timer on every event, with or without text, or to raise the timeout.

**Verification.** After the edit, send a prompt that triggers long thinking through `/chat/completions` and confirm that the response completes.